A help-desk technician gets a ticket from an analyst: an old conversation is gone, and so are the report and the interactive chart that Claude built in it. The organization uses Claude Desktop on third-party (3P) with `chatSessionRetentionDays` set, which deletes chats after that many days without activity.

Automatic deletion removes a chat whole. It takes the chat, its copies of attached files, its outputs, and the live artifacts (interactive pages) that Claude created in the chat. Two kinds of artifact can stay: those still in use, in version 20.10192.0 or later, and those that several chats changed, in 20.3155.0 or later. The analyst's chart fit neither case, and deleted sessions can't be recovered.

The technician may also find interactive pages left from much older chats. The live artifacts of chats deleted before Claude Desktop 4.16336.0 stay on the device.